`account_on_hold` is the structured error code that Claude Code returns when the Claude account behind the login has been suspended. It's used in two places: Claude Code's non-interactive mode, started with the `-p` flag, and the Agent SDK. The same condition corresponds to the `Your account is on hold` messages, which link to https://claude.ai/restricted for details and appeals.